**Q: I pressed Esc to stop `/ship` before it pushed, but there's a new commit on my branch. Didn't canceling roll that back?**

No. Claude Code's `/ship` command offers two chances to cancel in a terminal, one before the commit and one before the push, each marked by a line ending in `(esc to cancel)`. If you cancel after the commit but before the push, the commit that `/ship` made stays.

To undo that commit and keep your files, run this in your shell:

```bash
git reset HEAD~1
```